The Zoom Video SDK UI Toolkit can render blank or cropped when its container has no height. The Zoom plugin for Claude identifies this as the common cause on its UI Toolkit troubleshooting page and notes that it is common in flex layouts. The page's fix is to make sure the container has an explicit height, and it gives this CSS as an example:

```css
height: 100vh
```